**`permission_policy` on custom tools comes third**

`permission_policy`, added to a custom tool's own definition, sets that tool's permission policy in Claude Managed Agents (beta). Add it only after two other steps. First, make your application act on each call's outcome, because otherwise it can run calls that were denied or are awaiting approval. Second, update to the latest SDK version, since older tool runners and environment workers can run denied calls too. Tool runners in Python SDK 2.16.0, TypeScript SDK 1.16.0, Go SDK 2.17.0 and later handle the outcome logic.